Shrinking a conversation to its summary and three most recent messages can cut off tool calls that still need the original history. With async tools and beta threshold compaction in the Claude API, skip the replacement in two cases: a call had not finished when the summary was made, or a `tool_result` within those three messages answers a call located earlier. Instead, retain the existing list, add the response to it, and carry on with the request. Run both tests whenever a response contains a `compaction` block, which is the signal to use instead of `stop_reason`.